The scoring model of the lead-triage skill in Anthropic's small-business plugin gives each HubSpot lead a composite score from 0 to 100. Its HubSpot reference describes four dimensions, each scored 0–25, which are summed to form the composite. The reference's tables cover engagement, company fit, urgency and a recency penalty, and it marks the recency penalty as subtracted from the composite.